A team whose Agent Skills code relies on beta-shaped SDK types, and that isn't ready to migrate off `skills-2025-10-02`, should hold its Claude SDK below the release where `client.beta.skills` stopped sending that header. From Go SDK 1.68.0 or Java SDK 2.59.0, for example, the beta namespace returns the non-beta shapes. The types matching the beta responses are found in the earlier SDK releases.